Nothing but `null`, for every program and every customer. That is what a developer sees while building an admin screen for a data-pipeline assistant on Claude Platform. The screen retrieves each user profile, the record for one end customer, and prints the `programs` field, which has keys such as `cyber` and `efs` (Enterprise Frontier Safeguards). She wonders whether all the customers were turned down.

A `null` value says only that Anthropic has no status to report for that program. A refusal looks different: the value is an object whose `status` is `rejected`.

The uniform pattern has its own explanation to check. When Anthropic hasn't enabled programs for the platform's organization, every key is `null`. Her screen should label `null` as "no status reported" and show a program as applying only when its `status` is `active`.